**Keeping a corporate launcher in SSH remote sessions**

New Claude Desktop sessions can skip an SSH host's corporate launcher, the one in `processWrapper`, after `sshHostProgramsPreinstalled` is turned on. Such hosts require the remote server and Claude Code to be preinstalled like any other, plus one more key. That key goes into the profile or policy that already carries `sshHostProgramsPreinstalled`, and organizations using a bootstrap server or the Enterprise Admin Console set it there as well. Its name is `claudeCodeProcessWrapperEnabled`, and its value is `true`.